Sixty-four hexadecimal characters are what link a running install of a Claude Enterprise MCP tunnel to one certificate authority (CA). They are the SHA-256 hash output that `openssl x509 -noout -fingerprint -sha256` produces for the CA's certificate, with the label and colons stripped. When the tunnel's page shows several CAs under **Certificates** and you can't tell which one an install uses, this value, called the CA fingerprint, answers the question.